The Sponsor field of a SEP, a Model Context Protocol (MCP) proposal, names the Maintainer or Core Maintainer who acts on behalf of the sponsoring group, according to SEP-3398 (accepted 2026-10-14). That person is responsible for the proposal's status, labels and implementation tracking. A qualified Working Group lead may fill the role. When the Core Maintainer group is the sponsor, the Core Maintainer it designated fills it.